**My status line is cut off and feels laggy**

*I packed a lot into my Claude Code status line, including live `git status` output. Now text gets chopped and things lag. What should I change?*

These are two separate problems. The status bar has limited width, so long output may be truncated or wrap awkwardly. Trim what the script prints.

The lag comes from how often the script runs: Claude Code invokes it frequently during active sessions, so a slow command such as `git status` adds up. Cache slow results instead of recomputing them on each run. One working pattern writes git information to a temp file and refreshes it only when the file is missing or older than 5 seconds. Name the file with the `session_id` from the JSON input, which is stable within a session and unique across sessions.